An amateur soccer league's fixtures bot uses Claude Haiku 5.5, and one planning session has grown just past 100,000 tokens of schedules and pitch bookings. The developer assumes that on the lowest-cost model, mid-chat tweaks hardly matter.

The ratio is still about ten to one. In Anthropic's October 2026 prompt caching test on the Messages API (5-minute cache), reading a cached 101,000-token conversation on Claude Haiku 5.5 cost $0.005 on the prompt side. A top-level effort change cost $0.052 and a system prompt edit cost $0.063. Long context prices applied, because the requests exceeded 100,000 prompt tokens.

To keep reading the cache, the bot can change effort per message and deliver new instructions as a mid-conversation system message. A system prompt edit carries a second risk: on the Claude API it can get a 400 error when an earlier thinking block is sent back.